An organization whose machines run a mix of Claude Code versions should write `extraKnownMarketplaces` and `strictKnownMarketplaces` in its managed settings with those canonical spellings. Alternative spellings exist, but versions before v2.1.232 skip them. From v2.1.232 on, Claude Code treats an alternative spelling the same as the canonical key wherever that key is accepted. The alias for `extraKnownMarketplaces` is `additionalMarketplaces`, and the alias for `strictKnownMarketplaces` is `allowedMarketplaces`.